**Q: How do I teach the Auto mode safety check about our internal systems in Claude Desktop on 3P? And does it reach our developers who work over SSH?**

Use the `autoModeRules` key. It tells the Auto mode safety classifier, which reviews Claude's actions and blocks risky ones, what your organization trusts, and it lets you add block and allow rules. Its value has the same form as Claude Code's `autoMode` settings.

The key applies to tasks and to Code sessions, and that includes Code sessions on an SSH host. It doesn't reach a `claude` command that someone runs in a terminal or in a session's shell. For that case, deploy the `autoMode` settings in Claude Code managed settings on each device.